Six skills in one Claude marketplace plugin are marked as relating to a paid EAS service. They deal with app store deployment (`eas-app-stores`), web hosting (`eas-hosting`), EAS Observe (`eas-observe`), remote simulators (`eas-simulator`), over-the-air updates (`eas-update`) and the health of published updates (`eas-update-insights`). All six ship in the Expo plugin.